The dpa-review skill, from the privacy-legal plugin in Anthropic's claude-for-legal repository, sets expectations for the security and breach clauses of a Data Processing Agreement. For security measures, the annex should reference specific controls or standards; the skill regards "appropriate technical and organizational measures" with no annex as an empty promise. For breach notification, it looks for a defined trigger ("discovery" vs "confirmation") and a defined timeline. Common fights concern timeline tightness and the clock trigger, and the skill calls "without undue delay" vague.